**Code execution as a way to read tables**

Code execution on the Claude API lets Claude query a file inside a sandbox. For tabular data this is a form of efficient access: the model queries the table as a file, and the prompt does not have to carry it, which reduces input tokens. Fewer uncached input tokens shorten time to first token, the delay before a reply starts. The approach can add a call or add tokens elsewhere, so an eval on the workload decides whether to keep it.